**Keeping scan errors out of messages about plugin content**

A notifier that tells plugin authors "your files have a problem" must not fire when the content scan merely broke down. In that case the Plugins API still supplies a `reason`, but it names the cause of the breakdown, and `assessment` is absent. The field that separates the two situations is `status`, with the value `errored` marking the breakdown. In Python, for a `content_scan` object that is not null:

```python
def is_scan_error(content_scan):
    return content_scan["status"] == "errored"
```

Call this check first, and never treat `reason` as a finding when it returns `True`.